**Questions and answers: reference data and licensing in the Claude for Healthcare fraud-detection skill**

*What reference data does the skill use?*
The fraud-detection skill in Anthropic's experimental Claude for Healthcare plugin gets its reference data through a script called `fetch-reference.js`. The script pulls NCCI (National Correct Coding Initiative) tables, PFS RVU fee-schedule values, the LEIE exclusion list, revoked/opt-out lists, MCD coverage, Part B/D/DME benchmarks, ownership data and 51-state Medicaid policy text. The skill's README calls this data "All public, all reproducible." It is stored in a versioned `reference.duckdb`, and REFERENCE-DATA.md documents it.

*How is it downloaded?*
One command, run once from `skills/fraud-detection`, places about 2GB in `data-cache/`:

```bash
node scripts/fetch-reference.js 2026q3
```

*What follows the download?*
The user populates `corpus.duckdb` from a claims extract by following LOAD-CLAIMS.md, starts `claude`, and runs `/fraud-detection`. The `/workflows` command gives a live view of the per-finding fan-out.

*If the data is public, why is a license involved?*
CPT codes and descriptions are copyright of the American Medical Association (AMA), and CPT is a registered AMA trademark. Three of the ingested datasets, NCCI, PFS and MCD, carry the AMA's standard license notice, which can be read in the header of any fetched NCCI file. Use of CPT in the tool requires a valid AMA CPT license. Payers that process claims typically hold one, according to the README.

*Does the tool ship CPT content?*
It does not redistribute CPT content. It reads the files that users fetch under their own license.